`/architecture`, a skill in the Engineering plugin of Anthropic's anthropics/knowledge-work-plugins repository, works in three modes, each shown with an example prompt. Creating an Architecture Decision Record (ADR) is illustrated by "Should we use Kafka or SQS for our event bus?" Evaluating a design is illustrated by "Review this microservices proposal". The third mode, system design, has the example "Design the notification system for our app".